**The `anthropic_beta_claude_tag_*` Terraform resources**

The `anthropic_beta_claude_tag_*` resources, beta types in the Anthropic Terraform provider, manage Claude Tag in Slack for a Claude Enterprise organization. They authenticate with an Enterprise Admin API key, not the credentials that the provider's organization and Managed Agents resources accept. Give them their own configuration or provider block, pinned to the Claude Enterprise organization. When other provider blocks share the configuration, set `profile` in each one. Without it, those blocks can pick up the Enterprise Admin API key from `ANTHROPIC_API_KEY`.